A populated Income Statement passes review when historical revenue agrees with source data, expense lines add up to reported totals, and the four subtotals (Gross Profit, EBIT, EBT, Net Income) compute properly. The tax logic has to cope correctly with losses, forecast drivers have to point to the assumptions tab instead of hardcoded numbers, and movements from one period to the next should be directionally reasonable. That checklist appears in Step 4, Quality Checks by Sheet, of Anthropic's 3-statement-model skill in the anthropics/financial-services GitHub repository.